An engineer at an esports tournament platform is writing alerts in the company's log-monitoring system. Attestation changes from Claude already flow in, and the next item is an alert that fires if anyone switches off the Security posture page itself.

That alert would give false comfort. The events come from the Activity Feed of Claude's Compliance API, which records changes to attestations (the organization's recorded values for security controls) as `org_security_control_attestation_updated` activities. The feed does not record each time the Security posture page is turned off or on. A detection rule, meaning a rule that matches incoming activities and raises an alert, should therefore not be relied on to detect it.

Silence from such a rule would say nothing about whether the page was toggled. The engineer can keep rules that match attestation activities, such as one on `action` `cleared`, and note the page toggle as something the rules do not cover.